**Error 2 from a video subscribe call on Windows**

Error 2 returned by a video subscribe in the Zoom Video SDK for Windows points to a timing problem. The Zoom plugin's `video-sdk/windows` skill, published in the anthropics/knowledge-work-plugins repository on GitHub, attributes it to the app subscribing too early and lists it second among its most critical issues from real debugging. The remedy the skill gives is to move the subscription into the `onUserVideoStatusChanged` callback. For details it refers developers to its Video Rendering example.